**Code review: `ant beta:sessions connect` in an unattended job**

A pull request adds this line to a nightly script that runs with no interactive terminal. The goal is to follow a Claude Managed Agents session using the ant CLI:

```bash
ant beta:sessions connect sesn_011CZkZAtmR3yMPDzynEDxu7
```

**Comment 1: wrong command for a script (blocking).** Without `--web`, `ant beta:sessions connect` needs an interactive terminal, which this job lacks. For scripts, please switch to `ant beta:sessions:events stream` and `ant beta:sessions:events send`.

**Comment 2: keep `connect` in the runbook.** The command suits an engineer investigating by hand. It attaches to an existing session, loads the transcript, tracks it live, and lets the engineer message the agent, interrupt it, or allow or deny a pending tool call. Please note in the runbook that it needs ant CLI version 1.32.0 or later.

**Comment 3: say where the ID comes from.** The argument must be the ID of a session in the engineer's workspace. Since the script creates sessions, it can log the ID from the create response. Engineers can also look it up with `ant beta:sessions list` or in the Claude Console.

**Comment 4: explain the approval prompt.** Someone attaching may find the input line showing **Allow tool call?** That means a tool call is waiting for approval, either because its policy is `always_ask`, or because the policy is `auto` and the server reached no determination. The runbook should describe both cases so that the prompt is not mistaken for an error.